**Q: A teammate without admin rights offered to set up our customer's own bucket for Enterprise Frontier Safeguards. Anthropic hasn't approved that customer's profile yet. Can she start anyway?**

No, two prerequisites are missing. Setting up a customer's own bucket for Enterprise Frontier Safeguards (EFS) on Claude Platform requires the Organization Admin role. It also requires that you onboarded the customer and that Anthropic approved their user profile, so wait for that approval.

Check your organization's access as well. You need access to EFS in every case, and you need access to customer-managed keys only if you will register the customer's key. These requirements apply to Claude Platform. On other platforms, start by checking EFS availability.